`auth.type` names a Bundle credential's type in the Claude Tag API (beta, Claude Enterprise only), for example `bearer` or `oauth2_jwt_bearer`. An update that sends the `auth` object must include the credential's `type` in it, and that value can't change. To use another type, delete the credential and add another one with the type you want.